A server tool call without its result block can appear in a Claude Messages API response in which Claude is also calling a tool. That server call completes in a later response. The application's part is to run the tool Claude called and send the result back. This situation is identified by `stop_reason: "tool_use"`, where `stop_reason` is the field that states why generation ended. Note one exception: with Resumable Messages (beta) enabled on the request, follow that feature's procedure for `tool_use`.